# An Incident in Four Stages, Matched to MCP Servers

Suppose a team runs a service on Kubernetes, tracks errors in Sentry, talks in Slack and writes its documentation in Notion. The MCP server reference of the claude-automation-recommender skill, found in the claude-code-setup plugin of anthropics/claude-plugins-official, has an entry for each tool. MCP (Model Context Protocol) servers link Claude to such external services. The sequence below is illustrative, while the capabilities come from the reference.

**Stage 1: the deploy goes out.** Slack MCP, the entry for Slack workspace integration, is recommended for deployment notifications sent to alert channels. It is also recommended more generally for sending notifications wherever a team uses Slack. The skill treats Slack webhook URLs in the codebase as the sign that this server fits.

**Stage 2: errors appear.** The reference states that with Sentry MCP, Claude can look into Sentry issues, find their root causes and suggest fixes.

**Stage 3: the cluster is checked.** Kubernetes MCP is rated best for managing Kubernetes clusters, and its cluster debugging case covers pod logs and status. Its other two cases are K8s manifests, for deploying and scaling pods, and Helm charts, for package management. During this stage Slack MCP applies again, since incident response, with posting updates as the example, is one of its listed uses.

**Stage 4: the team writes things down.** Notion MCP is the reference's choice when a Notion workspace serves as documentation. It is recommended for reading and updating pages, for searching documentation in a knowledge base, and for creating summaries of meeting notes.